A developer who wants Claude to work with a Model Context Protocol (MCP) server has a choice to make. Writing a custom MCP client is possible, and the protocol's own guide on modelcontextprotocol.io explains how to build one. For connecting to MCP servers through a feature of Claude Platform itself, the thing to use is the MCP connector.